**My retry wrapper re-sends everything that isn't an API error. Should a turn ending in `schema_enforcement_failed` go through it as well?**

No. That `stop_reason` reports that the output never matched the schema, and a streaming tool runner loop in the Claude TypeScript SDK should stop on it. Throw an error type that your catch block passes along instead of retrying:

```typescript
class TruncatedToolInput extends Error {}

// inside the outer loop over client.beta.messages.toolRunner(...)
const message = await messageStream.finalMessage();
if ((message.stop_reason as string) === "schema_enforcement_failed") {
  throw new TruncatedToolInput("output never matched the schema");
}

// in the catch block
if (err instanceof TruncatedToolInput) throw err;
```

Note the form of the comparison, which casts `stop_reason` with `as string`. Keep retries for unparseable tool-input JSON and dropped connections, which are the cases meant for re-issuing a turn.